**`deployments.pause`, `unpause` and `run` (Anthropic Python SDK, beta)**

`pause`, `unpause` and `run` are action methods on `client.beta.deployments`, the Anthropic Python SDK's beta resource for Managed Agents deployments. Each takes only `deployment_id` and sends a POST to `/v1/deployments/{deployment_id}` plus `/pause`, `/unpause` or `/run`. `pause` and `unpause` return the `BetaManagedAgentsDeployment`. `run` returns a different type, `BetaManagedAgentsDeploymentRun`, which represents a run of the deployment.

```python
# client: Anthropic Python SDK client
deployment = client.beta.deployments.pause(deployment_id)
deployment = client.beta.deployments.unpause(deployment_id)
run = client.beta.deployments.run(deployment_id)
```